**Reading memories and their history with a read-only Google Cloud role**

A person with the read-only predefined role `roles/claude.viewer` on Claude Models on Google Cloud (Anthropic managed) can open a memory store, read its memories under the `/memories` subpath, and look through past versions under `/memory_versions`. One IAM permission covers all of these reads, including listing the memories within a store. The User and Admin roles (`roles/claude.user`, `roles/claude.admin`) have the same access. The permission behind it is `memoryStores.get`.